**Ten environment variables that can inject code into Claude Code's child processes**

Some environment variables can load code into a process that Claude Code's engine starts, including the command of a hook defined in managed settings. Ten of them are off limits to plugins a person installs: `NODE_OPTIONS` for the runtime; `BASH_ENV`, `ENV` and `ZDOTDIR` for a shell's start file; and the loader's `LD_PRELOAD`, `LD_LIBRARY_PATH`, `LD_AUDIT`, `DYLD_INSERT_LIBRARIES`, `DYLD_LIBRARY_PATH` and `DYLD_FRAMEWORK_PATH`. Setting or unsetting any of them with `$.env.set` is refused by `sec-default`, the organization security mod built into Claude Code.